**Docker Compose, self-hosted Claude Managed Agents. If I unpause an agent and some volumes are over the idle limit, how much time do I have?**

Only until the next check, so don't plan on a comfortable window. On Docker Compose, checks happen hourly or at a restart, and the first one after you unpause can delete a `/workspace` volume that is past the idle limit. Idle time can keep counting during the pause, so a long pause can push a volume over that limit.

The limit comes from `CMA_SANDBOX_WORKSPACE_KEEP` in `.env` and defaults to 7 days. Act before unpausing: once the agent is `paused`, have an administrator send a no-change update session request to each idle or `paused` session, just before the unpause.